**`usage.list_cost` at a budget pause**

`usage.list_cost` is the consumed list cost of a Claude Managed Agents (beta) session, meaning its consumption priced at public list rates. It lives in the session object's `usage`, next to the session's `budget` (`Usage` and `Budget` in C# and Go), and those two fields are how spend is monitored. On a session idle with `budget_reached`, the value is expected to equal `max_list_cost` or exceed it by a fraction, because the request that crossed the cap completed before the pause.